**Q: My site takes user comments and I need something to screen them. Is there a worked example of doing that with Claude, ideally one where I can change the rules myself?**

Yes. The Claude Cookbook has a recipe called "Building a moderation filter with Claude", written by Alex Albert and published March 3, 2024. It walks through building a content moderation filter for user-generated text, meaning text that the people on your site write, such as comments or post titles.

Its central idea is that the moderation rules and the categories are written directly in the prompt you send to Claude. Because the policy is ordinary prompt text, you can customize it for your community and experiment with different versions by rewording it. The recipe's examples are in Python and call Claude through the Claude API.